**Two kinds of agents in Claude Managed Agents orchestration**

Claude Managed Agents (beta, header `managed-agents-2026-04-01`) lets the agent that a session runs hand work to other agents. It can delegate tasks to subagents, or it can write a dynamic workflow, a program that runs many agents in the background. Whichever route the work takes, the agent that receives it belongs to one of two kinds, predefined or inline. Both kinds are usable under `subagents` and under `workflows` in the `multiagent` block of type `multiagent_20261001`, a type that Amazon Bedrock does not offer.

A *predefined agent* exists before the session starts. You create it, then name it in the `multiagent` block. It brings a complete configuration of its own: model, system prompt, tools, MCP servers, and skills.

An *inline agent* is never saved. The session's agent, or a workflow, defines it at the moment of handing out work. It runs on the model, tools, MCP servers, and skills of the agent that the session runs. When a workflow defines inline agents, the workflow writes a system prompt for each one.

Predefined agents are named in two independent lists. `subagents.predefined_agents` holds the agents available for direct delegation, and `workflows.predefined_agents` holds the agents that a workflow may use. Each list starts empty, and adding an agent to one leaves the other unchanged.

Inline agents need no setup, because they are enabled by default under both settings. An agent defined with only `{"multiagent": {"type": "multiagent_20261001"}}` therefore has two empty lists but can still define inline agents. To restrict the agent to what you list, set `inline_agents` to `{"type": "disabled"}` under `subagents`, under `workflows`, or under both.